Feature flags can be created, read, changed, toggled and removed from Claude using seven tools that share an `fe_` prefix. Creation has two tools, `fe_create_feature_flag_tool` and `fe_create_feature_flag_with_defaults_tool`. Reading is handled by `fe_get_feature_flag_tool` for one flag and `fe_list_feature_flags_tool` for a list. The remaining three are `fe_update_feature_flag_tool`, `fe_toggle_feature_flag_tool` and `fe_delete_feature_flag_tool`. The Claude marketplace plugin that supplies this set is Wingify.